"Shrink the system prompt" is the first task in the upkeep step (Step 5) of Anthropic's single-agent-loop-kit. Its scope is narrow: it deals only with what no single fold owned, a fold being the conversion of one subagent into a skill and tools in the main agent. That leaves three kinds of text: ordering rules between agents that are gone, rules that contradict each other, and lines written for an older model. Rules and descriptions that named a folded subagent are not part of it, because they came out with that fold and were scored with it.